**A late trial for changes that were left out**

Some latency changes to a Claude API workload reach the closing stages of a measured search without a full trial. One may have been cut from the combinations, the sets of changes switched on together, while another was only timed on one request or sized from logs and never ran on the eval. Each of these gets switched on once against the chosen result, and a helpful one goes in, after which the new result is checked one more time. These additions share the passes of the "remove each kept change once" stage.